# Look-alike pairs in the Claude Tag API and how to tell them apart

Four pairs of names are easy to swap when auditing Claude's Slack settings with the Claude Tag API, a beta offered to Claude Enterprise organizations only. The first two pairs appear in `sources`, the part of a channel response that says where each setting comes from when `include_inherited` is `true`.

**`slack_default` and `default`.** The first points to your Slack defaults, the organization-wide values set in claude.ai. The second appears when no level sets the value, leaving the built-in one.

**`slack_channel` and `slack_workspace`.** A `slack_channel` source, with its `slack_channel_id`, marks the channel's own value. A `slack_workspace` source, with its `slack_workspace_id`, marks a value inherited from the workspace. Here `enabled` is `false` in the channel because the workspace turned Claude off:

```json
"enabled": {
  "type": "slack_workspace",
  "slack_workspace_id": "slws_011CZkZnWa7xPc3uJfZe5LgT"
}
```

**`slws_…` and `T01ABCD2EFG`.** Both forms identify a workspace, but List Slack Channels takes Slack's own ID. Read it from `slack.workspace_id`, which is `slack.workspaceId` in Java, `slack.workspaceID` in PHP, and `Slack.WorkspaceID` in C# and Go.

**An audit and a sync.** An audit reports what applies in each channel and where Bundles (named sets of access such as connectors and repositories) are attached. Syncing settings from version control checks channels against configuration that you keep. For the question of who changed a setting, turn to a third tool: Claude Tag Activity Feed events.